A tech lead named Hana runs a long refactoring job through a coordinating agent in Claude Code. She wants it to hand work to exactly two kinds of helpers, one that edits and one that investigates, and has been begging it in the prompt not to start any others.

Claude Code can enforce this in the agent file. Helpers are subagents, started through the Agent tool, and the `Agent(agent_type)` syntax in the `tools` field names the types that may be spawned:

```yaml
---
name: coordinator
description: Coordinates work across specialized agents
tools: Agent(worker, researcher), Read, Bash
---
```

This limits `coordinator` to `worker` and `researcher`. One condition matters: the list takes effect only when the agent runs as the main thread, launched with `claude --agent`. If `coordinator` is itself running as a subagent, Claude Code ignores the list, and it can spawn subagents up to the depth limit.